CSP headers, cookie settings and CORS each have an entry in the Zoom plugin's Zoom Apps SDK troubleshooting guide. Wrong CSP (Content Security Policy) headers make an app load in a browser but not in Zoom, and the fix is to add:

```
frame-ancestors 'self' zoom.us *.zoom.us
```

Wrong cookie settings keep cookies from persisting, and the fix is to set:

```
sameSite: 'none', secure: true
```

CORS (cross-origin resource sharing) errors come from a backend URL mismatch; the frontend should fetch from the same origin, or CORS should be configured.